**Removing a tenant admin in Claude for Government**

Removing a tenant admin has had a different effect since Claude for Government release 2026.09.15.1 when the person is not yet in an organization. That release changed the outcome in two ways: the person can no longer request an emailed sign-in link, and the sign-in routing rules place them at their next single sign-on, as they would any other member.